A site reliability engineer already juggles separate windows for shipping releases, querying data, watching service health, and tracking code history. The last thing she wants is one more dashboard to keep open. Anthropic presents Claude Code as an answer to that complaint. The company says Claude Code connects with the command line tools that power development, and it names four areas: deployment, databases, monitoring, and version control. Its stated approach is: "Rather than adding another interface to juggle, it enhances your existing stack." A stack here means the set of tools a developer already relies on. Claude Code runs in the terminal, so by Anthropic's account she would use it in the place where her command line tools already live.